Renaming a Model Context Protocol (MCP) server while a conversation is running is covered in the migration guides for Claude Opus 5.6 and Claude Sonnet 5.6. On those models the Claude Messages API, through its beta MCP connector, rejects server names that contain unsupported characters, and a colon is one of them. A label such as `localhost:8080` is therefore refused with the 400 error `mcp_server_name_invalid`. Keeping the name short and limited to ASCII letters, digits, hyphens and underscores prevents the problem, and `example-mcp` fits that description.